`## Regulators we watch` is a table in the regulatory-legal configuration that Reg Monitor's `materiality-filter` worker reads. Reg Monitor is the Claude Managed Agent template for regulatory feeds in Anthropic's claude-for-legal repository. Teams add or remove regulators in this watchlist as their footprint changes. The README describes the watchlist as a coverage assertion that the deploying team made: a regulator left off it may still publish something material, and "Missing a regulator is a configuration bug, not a feed bug."